Noor, who manages accounting operations for a restaurant group, came in expecting a finished draft from the job Claude runs for her each weekday morning. On one day the run hadn't completed. On another, the draft lacked information from one of her connected tools.

Both symptoms can come from approvals. A connector gives Claude access to a tool such as a ledger or file storage, and some connector tools need the user's approval before Claude uses them. If such a tool needs approval during a Claude scheduled task run, the run may wait for her answer, or it may finish without that tool. Scheduled tasks have their own approval mode, which Noor can see by opening the task. She should also check each draft against its export before sharing it.